**Finding files by name versus finding text inside them**

A community theater keeps hundreds of lighting cue sheets and scripts as files. Its volunteer developer wants an agent to answer two questions: which files are cue sheets for act two, and which lines anywhere mention a cue number such as "LX 47." He has started writing his own indexing helper.

Claude Managed Agents (beta, header `managed-agents-2026-04-01`) already includes both lookups, separate from web search. `glob` does fast file matching with glob patterns, meaning wildcard patterns for file names, so it locates the cue sheets. `grep` searches text with regex patterns, so it finds the lines that mention a cue. An agent limited to searching and reading can be configured like this:

```json
{
  "type": "agent_toolset_20260401",
  "default_config": { "enabled": false },
  "configs": [
    { "name": "glob", "enabled": true },
    { "name": "grep", "enabled": true },
    { "name": "read", "enabled": true }
  ]
}
```